A new hire on a bakery-ordering chatbot has a first-day task: open a staging area in the Claude Console and note where its data will be stored. The ticket gives no directions.

The setting to note is workspace geo, which governs storage at rest and endpoint processing, and it is set while creating a workspace:

1. Open `platform.claude.com/settings/workspaces` in the Claude Console.
2. Click **Create workspace**, which leads to `platform.claude.com/settings/workspaces/new`.
3. Type a name, confirm the value shown in the **Workspace geo** field, and click **Create workspace**.

Currently the only value is `"us"`, and it can't be changed once the workspace exists. If the bakery uses Claude Models on Google Cloud (Anthropic managed), the Console shows no **Workspace geo** field at all, and every workspace there uses `"us"`.